**Editing history on models with preserved thinking**

On Claude API models with preserved thinking, appending updates is the safe way to change a conversation. Rewriting the system prompt, altering the tools, or modifying a message that precedes a thinking block causes trouble once that thinking block is returned in a request. A conversation in this state can resume after the invalid thinking blocks are removed. The failure is recognizable by an error message that includes `The block is bound to a different conversation`.